**Worked example: a first look at AI disclosure rules**

Nadia is a bench scientist who began the Claude Academy course AI Fluency for Scientists (beta) with no AI experience. The course requires none, and it is aimed at working life scientists in bench, computational or clinical roles. Its lessons last 2 to 7 minutes, and most are hands-on exercises in Claude, so she takes them between experiments.

She has used AI on a manuscript and reaches lesson 21, "Find out what you have to disclose," a 3-minute exercise. It tells her that many journals, funders and institutions now set rules for AI on three matters: what has to be disclosed, who counts as an author, and whether AI may be used to review other people's work. She cannot assume that one rule applies everywhere, because the rules differ between bodies and change over time.

To see what journals in her area say, she opens her course chat and sends Claude the lesson's survey prompt:

```
What are three journals in my field that have published AI policies? Link me to their policies, and give me an overview of what the policy is for each.
```

The overview is her starting point. The lesson then has her pick a journal she would like to submit to and look closely at its policy.

Before she submits, Nadia reads that journal's AI policy herself. She discloses what the policy asks for and puts the disclosure in the place it specifies. She would do the same with a funder's policy. AI helped with the manuscript, and she remains responsible for its content regardless of how it was produced.